The Benchling connector lets Claude pull data directly from a user's Benchling workspace, where a research team keeps its lab notebooks and study records. To set it up, the user opens Customize → Connectors in Claude, connects Benchling from there, and signs in with a Benchling account. Claude can then retrieve workspace data when the user asks about studies or experiments.